# Code review: allowing skills from MCP servers in Claude Code

The change under review adds this to an Enterprise organization's `managed-settings.json`, so that Claude Code can use skills supplied by MCP servers other than claude.ai connectors:

```json
{
  "disableDirectMcpSkills": false
}
```

**Comment 1: trust.** Anthropic doesn't scan these skills. A skill can contain instructions or code that cause Claude to take unintended actions, including through prompt injection. Please merge this only if we trust the servers that our members add.

**Comment 2: placement.** We use several managed sources, and a `false` has to be in the highest-ranked one. Confirm that this file is that source. Don't move the value to the Windows HKCU registry, because Claude Code ignores a `false` for this key there.

**Comment 3: leftover values.** Search every admin source for `true`. A single `true` keeps these skills off. It leaves the servers' tools and the connectors' skills working, so the conflict is easy to miss.

**Comment 4: what `false` covers.** On Team and Enterprise plans it allows the skills, with two exceptions: servers locked out by `strictPluginOnlyCustomization`, and an organization that isn't eligible. On other plans `false` is the same as leaving the key unset. On a cloud provider it allows the skills in Claude Code v2.1.347 or later, and the endpoint and compliance checks should be read first.

**Comment 5: versions.** Members need Claude Code v2.1.331 or later for skills from MCP servers, and v2.1.347 or later for skills from claude.ai connectors.